**My understanding is that srt's seccomp helper refuses to continue if it can't build its nested namespace. Correct?**

Correct. In Anthropic Sandbox Runtime (srt) on Linux, `apply-seccomp` is the binary that creates a nested user+PID+mount namespace and applies the syscall filter to your command. If creating that nested namespace fails, `apply-seccomp` aborts rather than running without isolation. When creation succeeds, `apply-seccomp` acts as PID 1 inside the namespace. That inner PID 1 sets `PR_SET_DUMPABLE=0`, which means it is not ptraceable, just as the unfiltered helper processes outside the nested namespace cannot be reached via `ptrace`.